To look for local part time work through Claude, a user might type "Find part time warehouse jobs near me". A search with a pay floor could read "Find remote customer service jobs that pay at least $20 an hour", and a request to apply could be as short as "Apply to the second job". All three are the sample prompts shown on the Claude marketplace listing for the ZipRecruiter plugin.